`claude plugin validate` is a Claude Code command that checks a plugin on your machine. It's useful when you've exported a plugin made with Create with Claude, in claude.ai or the Claude desktop app, and want to examine it before submitting it to Anthropic's directory. Run it on the unzipped plugin folder:

```
claude plugin validate
```

This check is available only if you have Claude Code installed, and it belongs to the step where you review the manifest and README.